**Our integration has been sending `fast-mode-2026-02-01` on every fast mode call to Claude Opus 5.5. A colleague told me we can leave it in and nothing will break now that the preview has ended. Is she right?**

She is right. According to Anthropic's changelog, the fast mode research preview is over for Claude Opus 5.5, so the `fast-mode-2026-02-01` beta header is no longer needed on requests to that model, and nothing breaks if your code still sends it. You can remove it from Claude Opus 5.5 calls or leave it in place.

Check which models your code calls before deleting the header everywhere. Fast mode remains a research preview on Claude Opus 5 and Claude Opus 4.8, and Anthropic says to keep the beta header on requests to those two models.